**Our config validator needs an allowlist. Which model IDs work with scheduled deployments in Claude Managed Agents?**

Twenty models support this beta feature, which starts agent sessions on a cron schedule. Six belong to the 4.x generation:

- `claude-haiku-4-5-20251001`
- `claude-opus-4-5-20251101`
- `claude-opus-4-6`, `claude-opus-4-7`, `claude-opus-4-8`
- `claude-sonnet-4-6`

The other fourteen, grouped by family:

- `claude-fable-5`, `claude-fable-5-1`, `claude-fable-5-2`
- `claude-mythos-preview`, `claude-mythos-5`, `claude-mythos-5-1`, `claude-mythos-5-2`
- `claude-opus-5`, `claude-opus-5-5`, `claude-opus-5-6`
- `claude-sonnet-5`, `claude-sonnet-5-5`, `claude-sonnet-5-6`
- `claude-haiku-5-5`

Copy the strings exactly. Only two entries, the Haiku 4.5 and Opus 4.5 IDs, end in a date suffix.